Two colleagues at a bike shop disagree about whether it's worth giving an AI model background before asking for product descriptions. Priya says that it makes a big difference, and Tom says that it wastes time.

An exercise called The Before-and-After, from Claude Academy's AI Capabilities and Limitations course, lets them measure it. They first write two or three lines defining what "good" looks like, clearly enough that a stranger could evaluate the output. For example: under 80 words, no jargon, names the type of rider. They run the bare request with zero context and save the result. They then open a fresh conversation and run the same task with a style guide, a past example, or constraints supplied upfront. Finally, they compare both outputs against the written definition and measure the gap.